When a Glean search should match either of two values for the same facet, both go in a single filter, because values listed together combine with OR. When two conditions must both hold, they go in separate filters, which combine with AND. The filter below matches Slack or Jira:

```json
"facetFilters": [
  {"fieldName": "datasource", "values": [
    {"value": "slack", "relationType": "EQUALS"},
    {"value": "jira", "relationType": "EQUALS"}
  ]}
]
```

Besides `EQUALS`, a comparison can be `ID_EQUALS`, `NOT_EQUALS`, `LT` or `GT`. The enterprise-search skill documents this mechanism as `requestOptions.facetFilters`.